Felix owns the repository behind his engineering firm's plugin catalog. Told that large-file storage broke a plugin, he deleted the relevant rules and committed. Users still get stub files.

He skipped a command. Claude Desktop on 3P installs placeholders for marketplace plugin files stored in Git Large File Storage (LFS). To restore them, the repository's owner removes the `filter=lfs` lines from `.gitattributes`, runs the following in a clone that has the full files, and commits:

```
git add --renormalize .
```

Without that command, the repository keeps the placeholders, which is what happened to Felix.

One step remains after he pushes the corrected commit. Any pinned commit has to be updated, and that includes the plugin's `sha` in `marketplace.json`, the catalog file that lists the marketplace's plugins.